**Why old Claude Science projects seem to be missing**

You open Claude, look for the projects you built in the standalone Claude Science desktop app, and find none of them. This is expected. Each project remains on the machine that ran the app, whether that was your computer or a server, and it shows up in Claude only once you add it yourself. To bring the projects in, use claude.ai/move-claude-science.